A conference captioning company forwards Claude's streamed session summaries to lobby screens and never stores them. A second Python service, for speakers, shows the same kind of summary live and then keeps the finished version. Should both stream the same way?

The Anthropic Python SDK has two approaches, and each service suits a different one.

For the lobby screens, `client.messages.create(..., stream=True)` fits. It uses less memory, because it returns only an iterable of the events in the stream and doesn't build up a final message object. The cost is having no ready-made final message, which this service never needed.

For the speakers, `client.messages.stream(...)` fits. This context-manager helper provides accumulation, SDK-specific events and access to the final message, obtained on the async client with `await stream.get_final_message()`.